**If-then reference for engineers building sign-up from a Claude connector**

With sign-up from your connector, Claude presents a dialog box offering **Continue with Claude** to anyone eligible who adds your connector. It's part of Signing in with Claude, a prerelease Beta Service that might not suit production use and whose endpoints, parameters and behavior can change.

**If your listing shows no dialog box yet,** remember that it's off by default. You ask Anthropic to turn it on, and Anthropic reviews the connector first.

**If the OAuth app's Who can link setting reads Test users only,** act before deploying. Add the tester's email address to the **Test users** list, display the Claude sign-in button only to test users (checking a cookie is one way), and confirm that the login page treats the browser as a tester's.

**If you skip that gating,** everyone who visits your login page sees a button that fails for them.

**If you click Connect and then Continue with Claude** on the connector's claude.ai test page, expect the pages you saw on your test server.

**If you log out of your product and click Test again,** choosing **Continue with Claude** should return you to the account you just created.

**If you log out again and choose Use a different login,** your own login page should load. Your Claude sign-in button should then lead to that same account.

**If all three checks are finished,** remove the connector from Claude, delete the account that the test created in your product, and log out.

**If the review later ends in Not approved,** contact Anthropic support to find out why. You're allowed to request the review again.